**The certificates Secret got deleted and syncing doesn't bring it back**

*Claude Enterprise MCP tunnel stack, Argo CD, our own CA, `setup.skip: true`. The Secret named after the Application is gone. How do I recover?*

With `setup.skip` at `true`, full syncs don't run the setup component, which is what creates that Secret. Set `setup.skip: false`, run one full sync, then return the value to `true`.

With your own CA, four situations call for this same sequence:

- The Secret that the setup component created is lost, as in your case.
- You have a new CA, at the sync where you replace your own CA.
- You have a new cluster.
- The tunnel ID or domain is new, at the sync that corrects a wrong MCP tunnel domain or ID.